To check from a shell which workspaces a federation rule is explicitly enabled in, put the rule's ID in `FEDERATION_RULE_ID` and an `org:admin`-scoped OAuth access token in `ANTHROPIC_API_KEY`, then run:

```bash
curl https://api.anthropic.com/v1/organizations/federation_rules/$FEDERATION_RULE_ID/workspaces \
    -H 'anthropic-version: 2026-10-21' \
    -H "Authorization: Bearer $ANTHROPIC_API_KEY"
```

The bearer value cannot be an Admin API key. The Claude API operation this command invokes is List Federation Rule Workspaces.